**Code review: an older Claude Code `keybindings.json`**

A teammate asked whether this shortcut file, written for an earlier Claude Code version, still works on v2.1.283 or later.

```json
{
  "bindings": [
    { "context": "Footer", "bindings": { "d": "footer:dismiss" } },
    { "context": "MessageSelector", "bindings": { "o": "messageSelector:select" } },
    { "context": "DiffDialog", "bindings": { "v": "diff:viewDetails", "h": "diff:back" } }
  ]
}
```

**`footer:dismiss`: delete it.** Naming the action keeps the file valid, but the key has no effect. Before v2.1.281 the action dismissed the selected artifact link, with Backspace and Delete as its keys. Don't confuse it with `footer:close` (default `x`), which stops the selected agent or workflow and dismisses the row of one that is no longer running.

**`messageSelector:select`: still works.** Before v2.1.283 the rewind menu's message list disregarded `Select` bindings and had five actions of its own: `messageSelector:up`, `messageSelector:down`, `messageSelector:top`, `messageSelector:bottom` and `messageSelector:select`. Bindings to those names now act in that list as the equivalent Select action. Tell the author that `Shift+K` and `Shift+J`, once default keys for jumping to the ends, have given way to `Home` and `End`.

**`diff:viewDetails`: still works.** Before v2.1.283 the diff viewer's file list also ignored `Select` bindings, and `Enter` opened a file's diff through this separate action. The binding now behaves as `select:accept` in the file list.

**`diff:back`: optional.** The action has no default key, and v2.1.203 removed its old default of Left in the detail view. Escape already goes back by way of `diff:dismiss`.

Both `DiffDialog` lines affect only the earlier diff viewer, which `/diff` opens outside fullscreen rendering with the `cc-plugin-diff` mod disabled in `/plugin`.